**Prune or condense: choosing a cleanup method**

The right cleanup for a Claude Managed Agents memory store (beta) nearing its 10,000-memory limit depends on what is taking up space. Content that is useful but scattered in fragments can be condensed by running a dreaming session, which produces a new output store that sessions then switch to. Entries that are stale or redundant can simply be removed. In Python, with `mem` as the memory and `store` as its store:

```python
client.beta.memory_stores.memories.delete(
    mem.id,
    memory_store_id=store.id,
)
```

This method calls `DELETE /v1/memory_stores/{memory_store_id}/memories/{memory_id}`.